Restoring a vintage motorcycle takes months, and a workshop companion app keeps the owner's chat with Claude going throughout. The Claude API already condenses the context for it. The C# developer now needs the line that saves each answer into the history without dropping anything that isn't plain text.

With compaction (beta) in the C# SDK, the reply goes back into `messages` as a `BetaAssistantMessageParam`. Its `Content` is built by wrapping each response block's `Json` in a `BetaContentBlockParam`, since response blocks cannot be assigned to param blocks directly.

```csharp
using System.Linq;
using Anthropic.Models.Beta.Messages;

BetaMessage resp = await client.Beta.Messages.Create(betaParams);

messages.Add(new BetaAssistantMessageParam
{
    Content = resp.Content.Select(b => new BetaContentBlockParam(b.Json)).ToList()
});
```

`betaParams` is the app's beta `MessageCreateParams` with compaction set, and `System.Linq` supplies `Select` and `ToList`. The trip through JSON leaves thinking blocks and compaction blocks intact.